Claude Platform's code execution tool gives Claude a sandboxed container in which to run two kinds of code, Python and Bash. Claude uses it to analyze data, to generate files, and to iterate on a solution. One version identifier is `code_execution_20260120`. A request that includes a code execution tool alongside the `_20260209` or later versions of web search or web fetch must use `code_execution_20260120` or later, because the API rejects older code execution versions in that combination.